**How to Explore Global Burden of Disease Data with Claude**

This guide covers IHME GBD, a connector in the Claude marketplace that lets Claude answer questions about the Global Burden of Disease (GBD) study from the Institute for Health Metrics and Evaluation (IHME).

**Step 1: Add the connector.** Its page is claude.com/marketplace/plugins/ihme-gbd, which carries an "Add to Claude" link.

**Step 2: Pick a subject.** Any country, region, cause or risk factor is a valid starting point. The data covers causes of death, disease burden and risk factors around the world.

**Step 3: Ask in ordinary language.** No special commands are required. The listing offers four samples:

- "What are the top causes of death in Nigeria?"
- "How has life expectancy in China changed over time?"
- "Which risk factors drive the most cardiovascular disease in Latin America?"
- "Compare child mortality across India's states."

**Step 4: Follow up.** Once results arrive, further questions can narrow them, broaden them or challenge them. After the question about Latin America, for instance, a user might narrow the focus to one country in the region.

**Step 5: Use a profile for an overview.** Besides direct queries, the connector has five ready-made profiles, each of a kind that produces a narrative overview with tables, charts and maps. They are named Location, Location Comparison, Disease, Sub-cause Comparison and Risk-Outcome.